**Streaming of strict tool inputs**

Strict tool use is the Claude API structured outputs feature enabled by `strict: true` on a tool, and it guarantees schema validation on tool names and inputs. In a streamed response, the inputs of a strict tool call have two possible delivery patterns. They can arrive all at once at the end of the call, or they can arrive one parameter at a time. Code that consumes the stream should handle both.